Aquarium hobbyists using a tank-care app can already ask Claude about uploaded filter manuals. The next feature lets them ask about an uploaded snapshot of their tank, and the Ruby developer expects to write a second request builder for pictures.

One builder is enough. When a `client.messages.create` call in the Anthropic Ruby SDK refers to a file stored with the Claude Files API, the content block's `type` is the only difference: `"document"` for something like a PDF, `"image"` for an image. The `source` keeps the same shape in both.

```ruby
manual_block = { type: "document", source: { type: "file", file_id: manual.id } }
photo_block  = { type: "image",    source: { type: "file", file_id: photo.id } }
```

`manual` and `photo` are objects returned by `client.files.upload`. Either block can sit in a user message's `content` array next to a text block. SDK 1.64.0 or later is required, and no beta header is sent.